Webhook questions stump the coding assistant for a smart-thermostat company, even though its 250-line API reference has a webhook section near the end. Nothing at the top of the file hints that the topic is covered.

The reference is part of an Agent Skill, a directory in which `SKILL.md` links to supporting files that Claude reads as needed. Any reference file longer than 100 lines should open with a table of contents:

```markdown
# API Reference

## Contents
- Authentication and setup
- Core methods (create, read, update, delete)
- Advanced features (batch operations, webhooks)
- Error handling patterns
- Code examples

## Authentication and setup
...
```

The list matters because Claude sometimes previews a file with a partial read. With the contents at the top, even a preview reveals the full scope of what is available. Claude can then read the complete file or jump to a specific section, such as the one on webhooks.